**Debugging tool calls without wading through every event**

*I'm trying to work out why my agent edited the wrong file. At the moment I pull the whole Claude Managed Agents session history and discard most of it with an `if` in Python. Can the API narrow it down for me?*

Yes. The list call accepts a `types` filter, and only events whose type you name are returned. For tool debugging, ask for the calls and their results:

```python
events = client.beta.sessions.events.list(
    session.id,
    types=["agent.tool_use", "agent.tool_result"],
)
for event in events.data:
    print(f"[{event.type}] {event.processed_at}")
```

The values are event type strings, which follow a `{domain}.{action}` pattern. Without the filter, the same call retrieves the session's full event history. Managed Agents is a beta feature (header `managed-agents-2026-04-01`), and the method lives under `client.beta` in the Python SDK.